**Q: I've heard Claude never gets my bank password when I hook up an account in Personal Finance. Is that right? And am I stuck with the connection afterward?**

You heard correctly. According to Anthropic's November 5, 2026 beta announcement, you connect an account to Personal Finance in Claude by signing in to your bank yourself, and Claude doesn't ask for or see your bank password. Personal Finance is the feature that lets you link bank and card accounts and ask Claude about your money. As for the second question, you aren't locked in: you can unlink an account at any time.